Whether a developer plans to build on Claude Managed Agents, the Claude Agent SDK, or the Messages API, working code for both a customer shopping agent and a store-side merchant agent already exists for that runtime. Four industries have examples that can be run: entertainment, telecom, travel, and retail. To carry the design over to a company's own systems, a Claude Code plugin does the scaffolding. All of this is packaged in the open-source Claude for commerce blueprint.